A TypeScript flashcard generator for language schools runs on Vertex AI with a regional endpoint, and its team wants the Anthropic-operated service, Claude Models on Google Cloud (Anthropic managed).

Data-location needs get checked first. Vertex AI's regional and multi-region endpoints have no match, because the location stays `global`. US-only inference requires `inference_geo: "us"` on each request. The move then goes as follows:

1. Do the first-time setup (a Marketplace subscription, two services to enable, and an Anthropic organization) and grant `roles/claude.user`.
2. Replace `AnthropicVertex` with the beta client.
3. Set the project and workspace ID through `ANTHROPIC_GOOGLE_CLOUD_PROJECT` and `ANTHROPIC_GOOGLE_CLOUD_WORKSPACE_ID`.
4. In older model IDs, replace the `@` before the date with a hyphen.

```typescript
import { AnthropicGoogleCloud } from "@anthropic-ai/google-cloud-sdk";

const client = new AnthropicGoogleCloud();
```